The tool names `render_citation_page`, `list_caisey_sessions`, `get_caisey_session` and `ask_caisey` appear together under the "Tools" heading of a single Claude marketplace entry. These four make up the tool list shown for CAISey, the AI-assisted tool that gives CAIS platform users access to alternative investment products data made available on the platform.